Claude Tag, which is Claude working in a Slack workspace, handles attachments in two ways depending on file type. Images and PDFs it reads directly. Any other type, such as a spreadsheet, code file, archive or document, goes into Claude's working files, and Claude opens it from there when the task calls for it. Both kinds are subject to size limits that depend on the file type.